Confirmation in seconds and a booking saved to Apple Wallet are what a traveler is told to expect after paying through the one link Claude gives for their chosen flights, hotels and tours. The exact wording is "confirmed in seconds and saved to Apple Wallet," and it is the claim of the Claude marketplace listing for the travel plugin AUTONOMAD.